Problems in an agent-driven modernization are cheaper to fix on a small slice of code than across a whole system. For that reason, Anthropic's forward deployed engineers advise finishing a small part of the codebase completely first, through review and landing under the promotion policy (the pre-agreed, tiered review path). The cycle repeats until the team is confident, and scaling to the full codebase comes only afterward. Their September 2026 code modernization guide labels this Step 6, "Run the modernization."